**Q: New to plugin manifests. With commands under core/ and under each extension folder, what do I write in plugin.json?**

List every nested command directory in the manifest's `"commands"` array. This layout is the "Plugin Within Plugin" pattern for Claude Code plugins, and the plugin-structure skill (plugin-dev plugin) shows this manifest for a core plus two extensions:

```json
{
  "commands": [
    "./core/commands",
    "./extensions/extension-a/commands",
    "./extensions/extension-b/commands"
  ]
}
```

The core directory gets one entry, and each extension gets a path of the same form. The skill notes, in its discussion of nested command folders, that Claude Code doesn't support nested command discovery automatically and that custom paths should be used. The manifest file is `.claude-plugin/plugin.json`.